A product lead at a young payments company is drawing up a list of banks that work with companies like hers, and one name keeps appearing in what she reads about banks using AI. She wants to know what kind of institution it is before she reads further.

Anthropic's customer case study describes MVB Bank as a small financial services company in North America, founded in 1999. It has two lines of work. For fintech companies nationwide, it powers fintech solutions in four areas: payments, card issuance, sponsorship lending and online gaming programs. In its established markets, it provides traditional retail and commercial banking services. The first line is the one relevant to her company, since payments is among the four areas. The case study also explains that MVB uses Claude to build reusable "digital workers," automations that take on the bank's routine manual work.